**Forced share stops and privilege changes in a Zoom Video SDK web app**

A user's screen share in the Zoom Video SDK for Web can be ended without their choosing it, for reasons that include `'PrivilegeChange'` and `'AnotherShareStarted'`. The app hears about such a forced stop through `passively-stop-share`. To follow the sharing privilege itself, the app reads `payload.privilege` whenever it changes, and the Zoom plugin's guide shows that value arriving with the `share-privilege-change` event.

```javascript
client.on('passively-stop-share', (payload) => {
  console.log('Forced to stop sharing:', payload);
});

client.on('share-privilege-change', (payload) => {
  console.log('Share privilege:', payload.privilege);
});
```